With Claude 3 Haiku generating and Claude 3.5 Sonnet serving as judge, an improved Retrieval Augmented Generation (RAG) pipeline reached an average recall of 0.69, an average F1 score of 0.54 and an average precision of 0.44. The basic pipeline had scored 0.66, 0.52 and 0.43 on the same three metrics. Re-running on current models should yield different absolute numbers. These figures came from the recorded run in Anthropic's Claude Cookbook RAG guide of July 2, 2024.